**Do disabling and renaming an API key take two requests?**

One request is enough. After an application moves to a replacement Anthropic API key, a Python script can deactivate the old key and give it a new name together. The deactivation is `status="inactive"`, the rename is `name="New Key Name"`, and the key is selected by its ID with the `apikey_` prefix. Both arguments belong to the Claude Admin API method `client.beta.organization.api_keys.update("apikey_...", status="inactive", name="New Key Name")`.